**Our `sso_enabled` check is handled automatically in Security posture. Surely attesting is only for controls Anthropic can't check?**

That limit doesn't exist. In claude.ai Security posture, most controls can carry an attestation, and automatic controls are among them. The check's outcome doesn't restrict this: an automatic control can be attested whether its check passes or fails.

The two things are different in nature. A check compares a control's current value with its recommended value. An attestation records what a person says about the organization's standing on the control, as Completed (`completed`), Accepted risk (`accepted_risk`), or Failed (`control_failed`). It is a statement and never the outcome of a check. Note the word "most": not every control accepts one.